Connector access for Claude Cowork is governed in two layers: an org-wide on/off switch, and then per-group control through custom roles. Connectors are the links that let Claude retrieve data from apps and services and act within them. Enabling a new connector gives it at once to everyone on a built-in role and to everyone whose custom role allows it, so admins should plan rollout communications with that immediate reach in mind.